**Approvals in Cowork cloud sessions**

Jonas, an operations analyst, runs Cowork cloud sessions in auto mode with a small script that approved requests for him. After an update, shell commands stalled or were turned down even though his script said yes.

His script is a `PermissionRequest` hook, and Claude Code 2.1.299 (October 14, 2026) limited it. In auto mode in Cowork cloud sessions, such a hook can no longer approve shell commands or subagents. Those prompts wait or are denied, so Jonas can't count on the hook for them.

The same release changed Claude in Chrome in Cowork cloud sessions outside auto mode. An action on an approved site that the safety classifier flags now asks the user instead of being refused, unless managed settings apply. Outside auto mode and without managed settings, Jonas gets to decide on such an action himself.